`CollaboratorListResponse` is a type in the Claude Compliance API that belongs to the "List project collaborators" endpoint, `GET /v1/compliance/apps/projects/{project_id}/collaborators`. It is defined as one of four variants:

```
CollaboratorListResponse = User or Group or Organization or OrganizationRole
```

A value of this type is therefore a `User`, a `Group`, an `Organization` or an `OrganizationRole`. The endpoint it belongs to lists the users, groups, and organization-wide grants on a project.